**Q: I get a lot of Word attachments that I need to review against the email chain they came with. Do I have to paste the whole thread into Claude in Word every time?**

No. The Claude add-in for Outlook shares its context with the Claude add-ins for Excel, PowerPoint, and Word, which lets a single conversation reach across the Office apps you have open. If a counterparty emails you a letter of intent, you can open that attachment in Word and Claude will already have the email thread as context. It works toward spreadsheets too: with an Excel model open, Claude can take figures out of an email and bring them into that model. Neither case needs copying and pasting between windows. Claude for Outlook is available on Pro, Max, Team, and Enterprise plans, but not on Free.